**Q: Our matters involve huge stacks of documents, so I'm curious: what did Harvey say about how Claude copes when the context is nearly full?**

Niko Grupen, Head of Applied AI at the legal AI company Harvey, addressed this in Anthropic's case study on the company. He said: "The ability to effectively reason over a maximally-utilized context window remains a significant challenge, and Claude performs really well at upper token thresholds." The context window is the amount of text a model can take in at once, measured in tokens, so his point concerns inputs close to that limit. The case study calls long-context reasoning critical for legal work involving extensive documents. This is Harvey's assessment, and neither specific token counts nor a Claude model version are given.